**Q: On Windows, git sits on a network share that's in my PATH. After an update, Claude Code doesn't seem to find it. What's going on?**

The lookup rules changed in Claude Code 2.1.321 (November 9, 2026). On Windows, when Claude Code finds programs that it starts itself, such as git, it skips relative PATH entries, UNC PATH entries (network paths), and links onto a network share. A git reached through any of those is passed over, so it needs to be reachable through a PATH entry of another kind. The same release made this lookup pick up PATH changes from settings.